After changing a Claude Managed Agents agent from Go, a program can learn the resulting version number without making another request. The beta update method, `client.Beta.Agents.Update`, hands back the updated agent paired with an `err` value, and the integer is on that agent. If the first return value is named `updatedAgent`, the number is `updatedAgent.Version`.

```go
updatedAgent, err := client.Beta.Agents.Update(ctx, agent.ID, anthropic.BetaAgentUpdateParams{
    Version: anthropic.Int(agent.Version),
    System:  anthropic.String("You are a careful code reviewer."),
})
if err != nil {
    panic(err)
}
newVersion := updatedAgent.Version
fmt.Printf("Agent is now at version %d\n", newVersion)
```